**Worked Example: Checking a Claude Ticket Router After a Product and Market Expansion**

Imagine a software company that routes support tickets with Claude. It launches a new product line and begins accepting tickets in Spanish and German alongside its primary language, English. All measurements below are illustrative; the targets are standard benchmarks.

**New ticket types.** Adaptation speed measures how quickly Claude adapts to new categories or changing ticket patterns. The team introduces the new product's ticket types and tracks how long it takes to reach satisfactory accuracy on them, using more than 90 percent as its bar. Accuracy passes that bar after 70 sample tickets. The aim is adaptation within 50–100 sample tickets, so the result is on target.

**New languages.** Multilingual handling compares routing accuracy across languages, and the aim is a drop of no more than 5–10 percent for non-primary languages. English measures 94 percent, Spanish 91 percent, and German 80 percent. Spanish is inside the allowance, while German has fallen too far.

**Customer groups.** Bias mitigation calls for regular audits of routing decisions across customer demographics, aiming for accuracy that is consistent within 2–3 percent for all groups. The audit finds 93 percent for one group and 92 percent for another, which meets the aim.

**Overall routing.** Of 1,000 tickets, 920 went to the correct team or individual on the first try, a routing accuracy of 92 percent. That sits within the 90–95 percent that industry benchmarks often target, a range that can vary with the complexity of the support structure. Eighty tickets were reassigned after initial routing, a rerouting rate of 8 percent. This is below the 10 percent ceiling but short of the 5 percent or less that top systems achieve.

German-language routing is the one result that misses its target.